**Our org has customer-managed encryption keys. Is that why nobody can use computer use or folders in Claude Duet for Mac?**

Yes, that setting rules out both features. Computer use (the beta feature that lets Claude see, click, and type in apps you allow) and folders (letting Claude search and read files in folders you add) aren't available in Claude Duet for Mac to organizations that have any of these:

- The HIPAA-ready configuration
- Zero data retention (ZDR) for Claude Code
- Customer-managed encryption keys (CMEK)
- A custom data retention period
- FERPA or K-12 settings

One item from the list is enough, and CMEK is on it. An organization that only has a custom retention period loses both features in the same way.